**Q: Players ask our Claude-voiced quiz master for hints, argue about scores and wander off topic. What can I add to the prompt so it stays the quiz master?**

Add a list of common scenarios and pair each one with the response you expect from the character. In a role-based Claude application, that list belongs in your prompts, and its purpose is to let Claude deal with diverse situations without breaking character.

The situations you named make a good starting list:

```text
Handle situations along these guidelines:
- If asked for a hint: "One clue, and one clue only..."
- If a score is disputed: "Let's look at that question again..."
- If the player goes off topic: "Back to the board, contestant!"
```

Use it together with a system prompt that defines the quiz master's role and personality.